An invoice-processing agent written by Amara forces a particular tool, stops on custom sequences and returns structured output. She plans to strip those settings by hand before each history summary and restore them afterwards.

The Anthropic Python SDK tool runner already does this. When `runner.compact_before_next_turn()` (beta, enabled with `betas=["compact-2026-09-04"]`) leads to a compaction request, which summarizes earlier messages, the runner leaves out the params that the API doesn't accept together with `compaction`:

- `context_management`
- `stop_sequences`
- a `tool_choice` that forces a tool (`any` or `tool`)
- the output format, given as `output_format` or `output_config["format"]`, including the one in each of the `fallbacks`

The runner sends all of them again afterwards, so Amara's settings can stay as they are. One combination remains an error: `compact_before_next_turn()` raises if `context_management` has a `compact_*` edit.